**Q: Finance wants to know ahead of time which per-model rates could hit our bill if we enable server-side fallback on the Claude API. How do I make that predictable?**

Name the models yourself. Server-side fallback is the beta feature that retries a refused request on another model, and its `fallbacks` field accepts a list of models. Each attempt is billed at the prices of the model that ran it, so an explicit list tells you beforehand which prices can come into play.

The tradeoff is maintenance. Once you write the list, keeping it up to date is your job. If knowing the possible rates in advance is worth that upkeep to your team, a named list is the option that fits.